Claude Code Action, published on GitHub as anthropics/claude-code-action, is licensed under the MIT License. Its README refers readers to the LICENSE file for the details. The project is a general-purpose Claude Code action for GitHub pull requests and issues, able to answer questions and implement code changes.